# Worked example: copying Priya's Claude Desktop on 3P data to a new Mac

An administrator is moving Priya's Claude Desktop on third-party (3P) data between two MDM-managed Macs that already meet the copy requirements.

**Before quitting.** Priya once changed her Claude files folder from the default `~/Claude/` (legacy installs use `~/Documents/Claude/`). On the old Mac, the administrator notes the folder under **Storage folder** in **Settings > Desktop app**. Before version 19.9903.0, it appears under **Cowork files** in **Settings > Cowork**.

**Quitting and clearing.** The administrator quits the app on both Macs without signing out, since closing the window isn't enough. The new Mac has an application-data directory, so the administrator deletes it, which removes whatever Priya created in it. Copying over it and replacing same-named files would make chats from the new Mac stop appearing in the app.

**Copying to the same paths.** These items go across:

* The application-data directory, minus its excluded files, such as any `reset-app-data` file
* The noted storage folder, plus the earlier `~/Claude/`, because projects that already had a folder there keep using it
* `~/.claude/` and `~/.claude.json`
* The folders and repositories that her projects, scheduled tasks, and Code sessions use

The data passes through an external drive. Because it holds full conversations, the administrator encrypts that intermediate copy, restricts access to it, and deletes it afterward. A Windows move would also need a copy tool that supports paths longer than 260 characters.

**Handling the old Mac.** Priya keeps using it for a week, so its scheduled tasks get turned off there. Left enabled, they would run on both Macs. One task recently missed a run, and it runs once soon after launch on the new Mac.